An odd result from a Claude Managed Agents (beta) session often traces back to a tool that failed. To check, open the session in the Claude Console's session viewer and read the per-tool failures in the **Tools** tab of the Inspector side panel. Errors that the session itself reported arrive as `session.error` events. For a summary from the agent of its actions and findings, put logging instructions in the system prompt.